"No coverage" and "Silent" are the fallback entries used when there is no current AI policy text to quote, the first for REQUIRED gaps and the second for ADVISABLE gaps. Both kinds of entry name the originating file, describe the practice and offer suggested language. A REQUIRED entry also states the gap itself, and its drafted text is meant to be specific and match the actual policy's house style. These fields are defined in the sweep report template of policy-monitor, a skill of the ai-governance-legal plugin in anthropics/claude-for-legal.